Filesystem semantics for the Model Context Protocol are to be added by widening the Resources primitive that already exists. For that reason, a separate set of `files/*` methods running parallel to Resources falls outside what the Filesystems Working Group is chartered to do. Such a method family had been proposed earlier, in a proposal that was closed on 23 January 2026: SEP-1708, MCP Client-Brokered Filesystem Access.